**Is `tags` on a local session a new format, or can I reuse my chat code?**

*I already parse tags on chats from the Claude Compliance API.*

Reuse it; the object has the same format as a chat's `tags` object. A session labeled with a cost code looks like this:

```json
"tags": {
  "cost_code": "CC-4410"
}
```

All three local session endpoints return it: list, retrieve, and messages. Tags are labels that users set themselves, and two conditions limit where they apply. The organization must be a Claude Enterprise organization that is eligible for tags. The session must be a local Claude Code or Cowork session (running on the user's machine) that isn't in a claude.ai project.